**What format does the gateway address take in Claude Code's managed settings? And if I typo it, does the whole file get thrown out?**

`forceLoginGatewayUrl` expects a string containing the complete URL, scheme included, so write the `https://` part too. It has no default value. In `managed-settings.json` it looks like this:

```json
{
  "forceLoginGatewayUrl": "https://claude-gateway.example.com"
}
```

A malformed value doesn't take your other policies down with it. When the string isn't a valid URL, the Claude Code sign-in screen reports the problem, and everything else in that managed settings file stays in effect. You only need to correct that one value.